Latency, in the context of the Claude API, is the time the model takes to process a prompt and generate an output. Several factors can influence it. The size of the model is one, the complexity of the prompt is another, and a third is the underlying infrastructure that supports both the model and the point of interaction. The term covers both halves of the work: handling the input and producing the response.